Prompt wording is the control for summary style in legal summarization on the Claude API. In Anthropic's example, which uses Claude Opus 5.6, the details of the prompt can be changed along three lines. One is verbosity, from brief to lengthy. Another is the amount of technical terminology. The third is the level of the summary, either a higher-level overview of the document or a lower-level account that stays closer to its particulars.